Imagine a script that syncs agent files to the Claude API, works in your shell, and halts on a build server right after showing its plan. The server offers no terminal, so the `ant` CLI cannot ask for approval and reports `cannot ask for confirmation without a terminal; re-run with --yes to apply, or --dry-run to see the plan only`. Decide what the job is for and pick the matching `ant apply` flag:

```bash
ant apply --yes .      # apply without a prompt
ant apply --dry-run .  # view the plan only
```